GitHub Actions, AWS, Google Cloud, and Kubernetes have something in common that matters for Claude API access: each can hand a running workload a signed token that says what the workload is, often called an OIDC token. A service that does this is an identity provider. Where one is present, a pipeline, server, or cluster can reach the Claude API on short-lived tokens instead of an API key. Claude Platform calls this method Workload Identity Federation (WIF), and it can't work without such a provider.